Pro, Max, Ultra and Team users, along with Enterprise users who held premium seats or Chat + Claude Code seats, had general availability of Anthropic's browser-based way of delegating coding tasks to Claude, according to an update dated September 23, 2026. Anthropic attached that update to its announcement of Claude Code on the web, and the update gave the feature's new name as cloud sessions.